*A maintainer tidying imports writes:* "What's under `com.anthropic.core` in the Claude API Java SDK? I'd like to list those imports explicitly, and I want the fully qualified names right the first time."

Three classes to know sit directly under that prefix: `JsonValue`, `JsonField` and `JsonSchemaLocalValidation`. A fourth, `StreamResponse`, is one level deeper, in the `http` subpackage, so its full name is `com.anthropic.core.http.StreamResponse`.

```java
import com.anthropic.core.JsonField;
import com.anthropic.core.JsonSchemaLocalValidation;
import com.anthropic.core.JsonValue;
import com.anthropic.core.http.StreamResponse;
```

The last line is the one to double-check, since it alone includes `.http`. Request and response types such as `MessageCreateParams` and `Message` are not part of `com.anthropic.core`; they come from the packages under `com.anthropic.models`.